For a weekly, monthly or quarterly summary of Google Analytics 4 (GA4) performance written in plain terms, Claude can use a skill that sets five measures against both the previous period and last year: sessions, users, engaged sessions, key events and revenue. Results are split by channel, by campaign and by landing page. This skill is named ga4-results-recap and is included in Google Analytics Skills by PaidSync.ai.